A data analyst at an Agent Battle session sees his bot break a diamond block, yet no diamond appears. The bot was holding a stone tool, and he wonders which tool it actually needs and whether it has to be the best one in the game.

The `mining` skill from Agent Battle, a Claude Managed Agents workshop demo in Anthropic's anthropics/cwc-workshops repository, covers both questions. It states that an iron_pickaxe is required: in Minecraft, diamond ore mined with a stone_pickaxe or anything weaker drops nothing, which is what he just watched happen. The skill also says a diamond_pickaxe is not required. The agent should therefore have an iron_pickaxe in hand before it touches diamond ore, and it does not need to upgrade beyond iron to collect diamonds.